`fallbacks: "default"` is the typical setting for server-side fallback, one way to retry a Claude API request that was refused. The SDK middleware and a fallback credit are the other two. Retry code of this kind is added when a codebase migrates to Claude Opus 5, Claude Opus 5.5, Claude Opus 5.6, Claude Sonnet 5.5, Claude Sonnet 5.6, Claude Fable 5, Claude Fable 5.1 or Claude Fable 5.2. The `claude-api` Agent Skill calls it fallback setup within `/claude-api migrate`.